"Turn any document into AI-ready structured data" is the tagline of a plugin in the Claude marketplace on claude.com whose job is converting real-world documents into clean, structured data ready for AI use. That plugin is Unstructured Transform. Anyone who wants to use it needs an Unstructured account, which is free, and can learn more about it at docs.unstructured.io/transform.